The nCino MCP is built on the open Model Context Protocol, abbreviated MCP in the connector's name. According to its listing in the Claude marketplace, it connects with no custom integration code. The connector links Claude to an nCino environment so that administrators can manage and troubleshoot their configuration through conversation instead of through the console.